Similar support tickets should receive the same classification from a Claude-based router whether they arrive today or later, since routing reliability depends on it. A team can check this by keeping a standardized set of inputs and testing the model against that set periodically. A rate of at least 95 percent is the goal. The metric tracked this way is called classification consistency.